**Controlling when users move to a new Claude model on Google Cloud**

An administrator who wants to choose the moment a team changes models, rather than leave it to Claude Code's built-in defaults, needs more than automatic recovery. If the default model can't be used when Claude Code launches on Google Cloud's Agent Platform (formerly Vertex AI), Claude Code drops to an earlier or lower-tier model by itself. Deciding the schedule for moving users onto a new model is done by pinning model versions to specific IDs.